**Q: Got the "Choose what happens to your personal data" banner in Claude. Not in our IdP. Who do I ask, and when?**

Ask your IT admin, and do it before the deadline for the Claude Enterprise domain claim. That banner means your organization has claimed its email domain, so your personal Claude account (Free, Pro, Max, or Ultra) on that domain will close. The deadline falls at least 30 days after the admin starts the claim. Your IT admin needs to add you to the company's identity provider (IdP) within that window, because anyone left out of the IdP can't sign in to the Enterprise workspace after migration. If you plan to bring your data along, ask for a seat as well.